The shared company profile of the claude-for-legal plugins, as the `employment-legal` plugin's `cold-start-interview` skill defines it, holds practice setting, company name, industry, what the company sells, size, jurisdictions, regulators, risk appetite and escalation names. If the profile exists, these items should not be asked again. Plugin-specific questions stay per-plugin; the skill's examples are playbook positions, review framework, house style and supervision model.